**Can I recover files from deleted sessions after the upgrade finishes?**

*Hi! We have some old sessions that were deleted, plus a few that vanished when we restored a backup. Their output files are still on disk. We're moving off self-hosted Claude Managed Agents 0.15.0 on Kubernetes, and I was going to collect those files afterward.*

Collect them first. An upgrade from 0.16.0 or earlier on Kubernetes can permanently delete the `/workspace` volumes of sessions that were deleted or lost in a restore. Both groups that you describe are at risk, and 0.15.0 is within the affected range.

While the old release is still running, identify those sessions from the log of the dispatcher, which manages an environment's sandboxes. Then copy the files that you need out of their volumes with your own Kubernetes tools.